**Trying a worker on your own machine**

To experiment with a worker for a self-hosted Claude Managed Agents server, begin in a fresh shell that has no `ANTHROPIC_API_KEY`. Paste in the exports for `ANTHROPIC_BASE_URL`, `ANTHROPIC_ENVIRONMENT_ID`, and `ANTHROPIC_ENVIRONMENT_KEY` from the output of `cma-server-admin bootstrap`. Skip the start command printed with them. Make the working directory yourself, since the worker won't, write the inputrc file, and launch the `ant` CLI's `ant beta:worker poll`:

```bash
mkdir -p "$HOME/cma-workspace" "$HOME/.config/cma"
cat > "$HOME/.config/cma/worker.inputrc" <<'EOF'
$include /etc/inputrc
set disable-completion on
EOF
histchars= HISTFILE=/dev/null INPUTRC="$HOME/.config/cma/worker.inputrc" \
  ant beta:worker poll --workdir "$HOME/cma-workspace"
```